Describing an app in ordinary language and getting production-grade software back is the purpose of the product made by Lovable. The first description is followed by further rounds of conversation, in which the person keeps refining the app until it fits their original idea. Anthropic profiles Lovable in a customer case study that lists its industry as software, its company size as startup, its location as EMEA, and the Anthropic product it uses as the Claude Platform.